No beta opt-in stands between a Claude API request and sandboxed code: the request can omit the `anthropic-beta` header, and an integration that still sends a legacy code execution beta header remains valid. Acceptance doesn't vary among supported models either, since each takes any of the three current tool types. From newest to oldest, with each built on its predecessor, those code execution tool versions are `code_execution_20260521`, `code_execution_20260120` and `code_execution_20250825`.